`Claude Code's sandbox would stop the watch` is a message that `/ship` could print on GitLab, Bitbucket, or Azure DevOps in Claude Code versions before v2.1.352. A watch is Claude's continued work on the merge request or pull request. The message appeared, for example, when the sandbox was on and the session wasn't in auto mode. Outside auto mode, switch to it and run `/ship` again. If the session is already in auto mode, push your branch yourself and follow its checks and comments on your host.